"Also check flood risk," types a farmer while a crop-advice agent is still comparing seed prices on the web and reading field records. The developer wants that remark to reach Claude right away and considers adding it to the message that carries the field records.

The Claude Messages API refuses this when a server tool such as web search is waiting: extra content beside the `tool_result` blocks fails with a 400 `invalid_request_error`. The app should hold the remark and keep continuing the turn until a response has a `stop_reason` other than `tool_use` or `pause_turn`. The remark then goes in as a new user message in the same `messages` list, as in this Python sketch:

```python
if response.stop_reason not in ("tool_use", "pause_turn"):
    messages.append({"role": "assistant", "content": response.content})
    messages.append({"role": "user", "content": "Also check flood risk"})
```

A request with Resumable Messages (beta) enabled handles `tool_use` and `pause_turn` by that feature's own steps.